Clicking **Activate** on the Claude page in the Google Cloud console launches the Anthropic setup flow for Claude Models on Google Cloud (Anthropic managed). The flow asks for a contact email address and sends a setup link to it. Anthropic uses that address for setup and service notices. It has one more use if you enable HIPAA readiness: Anthropic records it together with your acceptance of the Business Associate Agreement (BAA).